**Q: I'm new to this. I wrote a Claude skill for our pipeline summary and assumed it would go off every morning, but nothing happened. Aren't skills and scheduled tasks the same thing?**

They're different. A skill is a set of instructions for a task, and it runs when someone triggers it. A scheduled task is a saved prompt that Claude runs automatically on a schedule, with the same access as any other task: connected tools, skills and installed plugins, plus files on your computer while the Claude desktop app is open. What you describe is a common scheduled task, a daily pipeline digest that runs every morning at 8am and posts to Slack. Keep your skill, and create a scheduled task that uses it.